**Tool use helpers in the Anthropic Ruby SDK**

Tool use helpers are the parts of the Anthropic Ruby SDK that support tools, which let Claude call external functions. They come in three approaches. Manual tool handling, with `client.messages.create`, leaves the tool calls to your own code. Streaming tools, with `client.messages.stream`, deliver tool input as it streams. The auto-looping tool runner, `client.beta.messages.tool_runner`, executes tools and continues the conversation automatically; it is in beta.